# Decision guide: Zoom Phone scopes that are easy to guess wrong

A granular OAuth scope in Zoom Phone names an action and a resource, as in `phone:read:audio`. The reference file `granular-scopes.md`, part of the Zoom plugin in anthropics/knowledge-work-plugins, shows several cases where the endpoint name does not lead straight to the scope. The questions below address them.

**Is an unsuffixed scope available?** For the Audio Library, yes. Each of its endpoints lists a bare scope, an `:admin` scope and a `:master` scope, such as `phone:read:audio`, `phone:read:audio:admin` and `phone:read:audio:master`. For Auto Receptionists, Billing Account, Blocked List and Call Handling, the choice is between `:admin` and `:master` only.

**Which kind of audio is the app adding?** If it calls "Add audio items", choose `phone:write:batch_audios`. If it calls "Add an audio item for text-to-speech conversion", choose `phone:write:audio`. Each has `:admin` and `:master` variants too.

**Is the app unassigning one number from an auto receptionist, or all of them?** The answer does not change the scope. "Unassign a phone number" and "Unassign all phone numbers" share `phone:delete:auto_receptionist_number:admin` or `phone:delete:auto_receptionist_number:master`. Going the other way, "Assign phone numbers" takes `phone:write:auto_receptionist_number` with either suffix.

**Does the app read call handling settings?** Although the endpoint is called "Get call handling settings", its scope is plural and list-style: `phone:read:list_call_handling_settings`. Adding a setting uses `phone:write:call_handling_setting`, updating uses `phone:update:call_handling_setting`, and deleting uses `phone:delete:call_handling_setting`. All four need `:admin` or `:master`.